`download_gmail_attachment` is the tool that Claude uses to open and save attachments from Gmail emails, up to 12 MB each. Claude Desktop itself adds this tool to Google's Gmail MCP server when that server has a `managedMcpServers` entry, the administrator-defined configuration for an organization's MCP servers. This applies to Claude Desktop deployed on third-party inference and needs version 19.56994.0 or later.